Cleaning up old workspaces needs care if your app bills customers through their own OAuth access tokens. In Claude Platform Linked billing (beta), calls authenticated with those tokens run in a specific place, the workspace that you set as your app's default. Should that default workspace be archived, all the tokens in it are revoked.